**Tutorial: a spend-versus-cap readout in Python**

The goal is one line of output per Claude Enterprise member, showing what they have spent this month against their cap. The data comes from the Spend Limits API, which serves Claude Enterprise organizations only, and reading it takes an Enterprise Admin API key with the `read:spend_limits` scope.

```python
client = anthropic.Anthropic()

effective_limits = client.beta.organization.spend_limits.effective.list(
    user_ids=["user_01AbCdEfGh", "user_01JkLmNoPq"], period=["monthly"]
)

for effective_limit in effective_limits:
    scope = effective_limit.scope
    if scope.type == "user":
        amount = effective_limit.amount or "unlimited"
        print(f"{scope.user_id}: {effective_limit.period_to_date_spend} of {amount}")
```

**The filter.** Square brackets surround `"monthly"` because `effective.list` treats `period` as a list filter. If you later extend the script to change caps, drop the brackets there: `client.beta.organization.spend_limits.set` takes `period="monthly"` as a plain string.

**The type check.** The loop reads `scope.user_id` only after confirming that `scope.type` equals `"user"`.

**The right-hand number.** An effective limit is the cap that applies to the member. A null `amount` means no cap exists, and `amount or "unlimited"` turns that null into readable text. A cap of `"0"` is different and means included usage only. Since `"0"` is a non-empty string, it prints unchanged.

**The left-hand number.** Suppose one line reads `user_01JkLmNoPq: 0 of 75000` and you know that person has been using Claude all week. The output may still be correct behavior for the API. While the spend reading is temporarily unavailable, `period_to_date_spend` shows `"0"` in place of an error. Use the figure as information, and do not take a zero as proof that a member is idle.

Both numbers are decimal strings in minor units, such as cents.